"Add new value each touch" is the principle for follow-up emails, written at Medium formality, Medium energy and Low-Medium technical depth. "Show, don't just describe" covers demos and presentations, with Medium-High formality, High energy and High technical depth. "Ask more than tell" applies to discovery calls, at Medium formality, Medium-High energy and Medium technical depth. All three settings appear in the Tone-by-Context Matrix of Tribe AI's Brand Voice plugin for Claude Cowork.